Infrastructure resilience, compliance pathways, and scaling considerations for global organizations are the three deployment subjects that an Anthropic and Asana webinar on Claude-powered AI agents covers together. They appear under the heading "Enterprise deployment realities." The session that includes them features Tony Chang of Asana and Janak Sevak of Anthropic, and it can be watched on demand as "How Anthropic and Asana transform work at scale with AI agents."